**Question:** Before each Claude API call, I measure my input and subtract it from the context window so I know how much output to ask for. It's tedious. Is there a way to skip that?

**Answer:** Yes. On September 29, 2025, the Claude API introduced the stop reason `model_context_window_exceeded` for this situation. A stop reason is the value in a response that reports why generation ended. This one lets you request the maximum possible tokens without calculating input size first.

In practice, you drop the subtraction step, ask for the maximum, and have your response-handling code recognize `model_context_window_exceeded` as one of the possible stop reasons. If that code only expects stop reasons that existed before September 29, 2025, add a case for this value.